A wholesale baker supplies a café that now has three unpaid bills, one of them far older than the rest. Should he send three emails, and should that old bill make the message harsher?

The consolidation rule of the invoice-chase skill, in Anthropic's Small Business plugin, answers no to both. When a customer has several overdue invoices, they go into one email. It lists each invoice with its number, amount and due date, and then states the combined total. The tone comes from the customer's score, which reflects 12 months of QuickBooks payment history, and not from the score of the most overdue invoice. If the café is scored `good-payer`, having paid on time or early on at least 75% of invoices, the single combined email is Gentle even though one bill is long overdue.